# Administrator Questions About Claude API Workspaces

These questions concern fields of the `BetaWorkspace` object, which `POST /v1/organizations/workspaces` (Create Workspace) returns.

**Our customer-managed encryption key (CMEK) is on Azure. Where do we enter the Workspace's `compartment_id`?**
Nowhere. `compartment_id` identifies the Workspace's encryption compartment, and on both Azure and GCP Anthropic enforces the compartment binding automatically. Your key configuration does not have to reference the value.

**On Claude Platform on AWS, when will we learn that our key policy is wrong?**
At attachment time. A key set through `external_key_id` is validated against the Workspace as it is attached on that platform, so the request that attaches the key returns an error if the policy has a problem.

**Can we label Workspaces by team or project?**
Yes, with `tags`, which stores user-defined key-value pairs of strings. One naming rule applies: a key may not start with `anthropic`. A request body such as this one follows the rule:

```json
{
  "name": "Billing service",
  "tags": {"team": "billing", "stage": "staging"}
}
```

A key like `anthropic-team` would break it.

**Which values can `inference_data_privacy.human_review` report, and what turns review off?**
Its `type` is either `"enabled"` or `"disabled"`. Anthropic's human review is off only for as long as the type is `disabled` and Anthropic's approval remains in place; the setting without a standing approval is not enough. To see the field, send `efs-2026-10-01` in the `anthropic-beta` header, and expect it only if the corresponding feature is enabled.